# Postmortem: a video render that lost its result after compaction

**System.** A media agent runs on the Claude Messages API with `claude-opus-5-6` and async tools. The application answers each `render_video` call at once with a `tool_result` whose `status` is `"running"` (a running result) and later sends a second `tool_result` for that call (a late result).

**First failure.** When the conversation grew long, the team set the `compaction` parameter, which is compaction on demand. The request returned a 400 error. That feature is not available once `messages` holds a running or late result, and waiting for every render to end would not have helped. The team moved to compaction at a token threshold, the `compact_20260112` edit, which is a separate mechanism and is supported.

**Second failure.** The history code deleted everything before each `compaction` block. One render was still running at the block, meaning that its latest result before the block had `status: "running"`. The request carrying its late result returned a 400 error because the earlier messages were gone. With them in place, the call would have accepted later results as usual, whether or not the block held a summary.

**Changes made.**

1. A block whose `content` is `null` has no summary. The API ignores it and nothing is compacted, so the original messages stay.
2. If a call was running at a block, the earlier messages stay, even after that call ends.
3. Deletion happens only at a later `compaction` block that has a summary and at which no call was running. It also undoes any `tool_addition` or `tool_removal` block among the deleted messages.
4. Size estimates use token counting, which includes the text that the API adds to results and any call that Claude still receives after a compaction summary.